**We update our agent often. How do I keep production sessions in Claude Managed Agents on a version we've already tested?**

Pass `agent` as an object instead of a string. On a CreateSession request, a string such as `"agent_abc123"` is shorthand for that agent's latest version. The object form `{type: "agent", id, version}` names one specific version:

```json
{
  "agent": { "type": "agent", "id": "agent_abc123", "version": 4 },
  "environment_id": "env_abc123"
}
```

The two fields shown, `agent` and `environment_id`, are the required ones for any session. Use the string where you want the newest definition, and the object where you want the tested one. In Python and TypeScript the call is `client.beta.sessions.create`, and the SDK adds the beta header `anthropic-beta: managed-agents-2026-04-01` automatically.